In Claude Managed Agents (beta), two event families report progress on an outcome-oriented session, meaning a session given a target result and a rubric that a separate grader checks the work against. The `agent.*` events, such as messages and tool use, show the agent moving toward the outcome. The `span.outcome_evaluation_*` events show how many iteration loops have run and how the grader's feedback process is going. Both arrive on the session event stream, and the second family appears only when the session is outcome-oriented.